**Briefing: what one recorded build of the knowledge-wiki quickstart cost**

The knowledge-wiki quickstart lives at `managed-agents/knowledge-wiki` in the GitHub repository anthropics/claude-quickstarts. It reads a set of documents once into a wiki of plain markdown, held in a Claude Managed Agents memory store, and agents then answer questions from that wiki. Its worked example is a completed take-private deal, built from public SEC filings that come in size-tiered sets called tiers.

*The measured run.* The notebook ships with the output of a recorded run on `core`, the default tier, which consists of 8 filings and 2.8 MB of text. That run took 23 minutes and cost about $16 at list price. The figure describes that one run: a user's own time and cost will vary with the model, the corpus and current pricing.

*The models behind the figure.* The recorded run kept the quickstart's default models. Claude Haiku 5.5 served the agents that read. Claude Sonnet 5.5 served two roles: the lead agent, and the raw-documents baseline, an analyst that searches the documents with no wiki so that the notebook can compare what a question costs with the wiki and without it.

*What was not measured.* No tier other than `core` was recorded. For a different tier, or for a folder of the user's own documents, the notebook prints a list-price estimate before it builds the wiki. If that estimate is over the user's budget, the notebook stops.